**Zoom Tasks collaborator scopes**

`tasks:write:collaborators`, `tasks:delete:collaborator` and `tasks:read:list_collaborators` are the granular OAuth scopes for the collaborator endpoints of Zoom Tasks. The first adds collaborators to a task and is plural. The second removes a collaborator and is singular. The third gets a task's collaborators and carries a `list_` prefix. An `:admin` version exists for each. The partner-built Zoom plugin for Claude documents them in `skills/oauth/references/granular-scopes.md` in anthropics/knowledge-work-plugins.